The tres-asc845-swap-reprice-skill in the TRES Finance plugin for Claude Code includes two scripts. `scripts/orchestrate_reprice.py` is the primary entry point: it parses the JSON returned by the TRES Finance MCP server, filters it, prints a preview, and writes the plan and the mutations. `scripts/reprice_swaps.py` is the core ASC 845 repricing engine. The orchestrator imports it, and it can also be used standalone.

```bash
python3 orchestrate_reprice.py \
  --input /path/to/swap_reprice_input.json \
  --account-name "Swaps Clearing Account" \
  --output /path/to/reprice_plan.json \
  --mutations-output /path/to/reprice_mutations.json
```